**"Read" and "write" as rate-limit categories**

A write, for rate limiting in the Claude Enterprise Plugins API, is one of these operations:

* Creating a plugin or a version
* Changing the served version (the one members receive)
* Deleting
* Setting or removing an installation setting
* Updating a marketplace

A read is a call to any `GET` endpoint of the API. Marketplace validation, which checks marketplace content before it is connected, is counted with the reads as well.